A news aggregator runs a main agent and three subagents on self-hosted Claude Managed Agents. To keep Keycloak tidy, the developer wants one shared account for all four, placed in a group that holds their permissions.

Keycloak doesn't check the `agent_id` in a workload authorization grant, so separate users take the place of that check. Every agent and every subagent gets its own Keycloak user, which makes four users here, and none of them belongs to a group.

On each user's **Role mapping** tab, the developer assigns only the roles of that agent's scopes. A subagent with a single scope gets that scope's role alone. Keycloak also adds a `default-roles-` role to the user, and it can stay. The deployment's operator supplies each agent's ID and scopes.